**Programs and grants on Claude Enterprise plans**

Anthropic runs several verification programs. One is the Cyber Verification Program (CVP), and others give access to models that might not be generally available. An organization finds out which programs are open to it in Anthropic's Verification Portal, and it applies there as well.

Approval alone doesn't give anyone access. Once an application is approved, Anthropic issues the organization a "program" or "grant." The grant belongs to the organization, and it can be used only after the organization assigns it to a group of its people.

On Claude Enterprise plans, that assignment runs through a custom role. The grant is added to a role, the role is assigned to groups, and the members of those groups receive access through the role.

The role can come from either side, depending on the program:

- **Anthropic creates the role.** It carries the message "Granted by Anthropic and managed centrally. These grants are read-only." The organization can't change which grants it holds, but it can assign groups to it.
- **The organization uses its own role.** The grant is added to a role that the organization created.

Grants appear in two places in the interface: the Grants page under Organization settings, and the Grants section on a role's Models tab. Both exist only on Enterprise plans, and grants show up only after Anthropic has issued one to the organization. Someone who can't find these pages is either in an organization that has no grant yet or holds a role that can't view them. The Anthropic account team or an Owner of the organization is the right contact in that case.